**Kapture is limited to one browser connection at a time, right?**

No, that limit does not apply. The Claude marketplace listing for Kapture Browser Automation names "Support for multiple simultaneous browser connections" as one of its key features, so more than one connection can be active at once. Kapture is a browser automation plugin that lets AI assistants like Claude control web browsers through a Chrome DevTools extension, bridging Model Context Protocol (MCP) clients and the browser. Support for simultaneous connections is listed together with its other features, such as navigating and controlling browser tabs, and its tools include `list_tabs`, `tab_detail`, `new_tab` and `close`.